`ANTHROPIC_API_KEY`, `ANTHROPIC_AUTH_TOKEN` and `apiKeyHelper` are Claude Console credentials that can outlive a move to Claude Enterprise. The first two are environment variables, typically set in shell profiles, dotfiles and CI configs, and the third is a Claude Code setting. Any of them silently takes precedence over a new login. A developer should remove them before running `/login`, the Claude Code command that switches authentication method. Otherwise the login looks successful while usage is still billed to the old Console organization. Credentials that CI pipelines rely on should stay until automation has a working credential plan.